The computer use tool carries risks unlike those of standard Claude API features, and internet access heightens them. Four precautions are suggested. A dedicated virtual machine or container with minimal privileges guards against direct system attacks or accidents. Withholding sensitive data, such as account logins, from the model prevents information theft. An allowlist of domains reduces exposure to malicious content. A human should confirm decisions that might have meaningful real-world consequences.